**Questions about leaving Auth0 for Descope**

A technical lead weighing whether to move from Auth0 to Descope and a developer carrying out that migration are served by the same skill in Claude. It is meant to apply to any question about this migration, regardless of which role the person holds. The skill ships in the Descope plugin in the Claude marketplace under the name `auth0-to-descope`.